Leila's background jobs in Claude Code are behaving oddly, and she wants to watch what the process in charge of them is doing while she reproduces the problem.

That process is the supervisor, which hosts Claude Code's background sessions. Its log file is `~/.claude/daemon.log`, and this command follows it, printing new lines as they arrive until she presses `Ctrl+C`:

```bash
claude daemon logs
```

She can leave that running in one terminal and trigger the problem in another.

A second command takes a different approach. It runs the supervisor itself in the foreground of the current terminal, printing its log there:

```bash
claude daemon run
```

`claude daemon logs` only follows the log file, whereas `claude daemon run` actually runs the supervisor.